**Runbook: saving refreshed OAuth tokens to a Claude Managed Agents vault from PHP**

Use this procedure once your application has refreshed a user's OAuth tokens for an MCP server and holds new values. It applies to the beta Managed Agents API in the Anthropic PHP SDK. A vault is a container of credentials that sessions attach, and the credential type for OAuth access to an MCP server is `mcp_oauth`.

**1. Choose the call.** Everything about vaults sits under `$client->beta->vaults`. Of its calls, `create` makes a vault, `credentials->create` adds a credential, `credentials->update` rotates one, and `archive($vault->id)` archives the vault. A refresh is a rotation, so the call is `credentials->update`.

**2. Gather two IDs.** You need the ID of the credential and the ID of the vault that contains it. The credential ID is passed first, by position, and the vault ID follows as `vaultID`.

**3. Place each new value at its level.** The `auth` array has two levels. `access_token` and `expires_at` are top-level keys. `refresh_token` is nested under `refresh`, which is also where `token_endpoint`, `client_id` and the space-separated `scope` (for instance `'channels:read chat:write'`) were set when the credential was created.

**4. Send the update, keeping the type.** The `auth` array still states `'type' => 'mcp_oauth'`, even though the credential already exists.

```php
$client->beta->vaults->credentials->update(
    $credential->id,
    vaultID: $vault->id,
    auth: [
        'type' => 'mcp_oauth',
        'access_token' => 'xoxp-new-...',
        'expires_at' => '2026-05-15T00:00:00Z',
        'refresh' => ['refresh_token' => 'xoxe-1-new-...'],
    ],
);
```

**5. Archive only when the vault itself is to be archived.** That is a different operation from rotation, and it takes the vault ID alone:

```php
$client->beta->vaults->archive($vault->id);
```